Suppose spend in a repository should be logged under the `payments` group on a Claude apps gateway, with Claude Code v2.1.327 or later on gateway replicas and developer machines. The value must match what the identity provider sends character for character, case included, and it must be the Object ID if Microsoft Entra ID sends group Object IDs. A repository's `.claude/settings.json` takes effect only after the developer trusts the folder, though any settings level can hold the key, which is `attributionProject`.

```json
{
  "attributionProject": "payments"
}
```